Someone browsing the Claude marketplace for Model Context Protocol (MCP) integration with Azure, along with tooling for it, will find a plugin listed for that purpose. The plugin is called Azure MCP Server, and its page is claude.com/marketplace/plugins/azure-mcp-server. The listing names two things that the plugin provides for Azure: MCP integration and tooling.